**Two services, two installs, one question about dates**

A bike-share company has two Node.js services that call Claude: one drafts replies to rider complaints, and the other labels repair reports. An engineer filling in a dependency inventory wants to record which dated revision of the Claude API each service talks to.

She can work it out from the installed version of the Anthropic TypeScript SDK, `@anthropic-ai/sdk`. Each request carries an API version, and the SDK uses the one that was current when its major version (the first number in the version string) came out. API version `2026-10-21` first appeared in SDK 1.0.0. If the complaint service runs 1.0.0, it sends requests with `2026-10-21`. If the repair service runs a release older than 1.0.0, it does not. Two services on the same major version share an API version.